The `artifacts` array on a Claude Compliance API chat message lists versioned documents, for example code or Markdown, that the assistant generated or updated in its response. Claude Enterprise organizations receive it from the Get chat messages endpoint. An entry carries `id`, `version_id`, `title` and `artifact_type`:

```json
{
  "id": "claude_artifact_01HqRsTuVwXyZa2BcDeFgH4J",
  "version_id": "claude_artifact_version_01KmNpQrSt3UvWxYz5AbCdEfG",
  "title": "Dashboard Requirements Draft",
  "artifact_type": "text/markdown"
}
```